**Q: Buffer sizes for a Zoom I420 frame? I need to know how many bytes to read per plane.**

The Y plane of an I420 (YUV420) frame is full resolution, so it takes width × height bytes. The U and V planes are each a quarter of that, or (width/2) × (height/2). A whole frame therefore takes width × height × 1.5 bytes. The zoom-meeting-sdk-windows skill in the partner-built Zoom plugin computes the sizes this way for a `YUVRawDataI420* data` frame from the Zoom Meeting SDK for Windows:

```cpp
int width = data->GetStreamWidth();
int height = data->GetStreamHeight();

size_t ySize = width * height;
size_t uvSize = ySize / 4;  // (width/2) * (height/2)
```

For a 1280x720 frame, that works out to 921,600 bytes for Y and 230,400 bytes each for U and V, a total of 1,382,400 bytes.